To have Claude find web content and then read it in full within a single Messages API call, declare two tool definitions side by side. With the Anthropic Python SDK and the model `claude-opus-5-6`, that means one entry of type `web_search_20250305` and another of type `web_fetch_20250910`, the basic fetch version, both passed in `tools`:

```python
client = anthropic.Anthropic()

search = {"type": "web_search_20250305", "name": "web_search", "max_uses": 3}
fetch = {
    "type": "web_fetch_20250910",
    "name": "web_fetch",
    "max_uses": 5,
    "citations": {"enabled": True},
}

response = client.messages.create(
    model="claude-opus-5-6",
    max_tokens=4096,
    messages=[
        {
            "role": "user",
            "content": "Read the README from the anthropics/anthropic-sdk-python repository",
        }
    ],
    tools=[search, fetch],
)
```